A consulting firm charges Claude costs back to departments with a report filtered to two products, `chat` and `cowork`. Lately the filtered total falls short of the unfiltered one, even though staff are as busy as ever.

One cause to check is Chat and Cowork unified, which brings Cowork's features into claude.ai chat. The Claude Enterprise Analytics API reports most of that activity under its own product value, `chat_cowork_unified`, and not under `chat` or `cowork`. A cost or usage report filtered by product omits this usage unless `products[]` includes the value.

The fix is one more entry in the filter. List parameters use bracket notation and are repeated once per value:

```
products[]=chat&products[]=cowork&products[]=chat_cowork_unified
```

Pagination cursors are bound to the query that issued them, so the changed request starts from the first page without a cursor.